**Q: New to mods here. How do I pretend that Claude ran a Bash command, so my Claude Code mod's tool hook gets tested without anything actually executing?**

A: Fire the call yourself and stub the answer. In a test run with `claude plugin test`, the test's `$` acts as Claude Code, and `$.tool.call` takes the tool's name and its arguments as fields of one object. Before that, register a `tool.call` stub with `on`. A stub answers in Claude Code's place, and this one returns `{ result }`:

```typescript
on('tool.call', () => ({ result: 'ok' }))
await $.tool.call({ tool: 'Bash', command: 'ls' })
```

The call goes through your mod's `tool.call` hook, and the stub answers it when the hook passes it on. No `ls` runs.